**Our AWS roles all follow a house naming scheme. Can our admin give Anthropic's verification role a name that fits it?**

Leave it unchanged. The setup that grants verification access has to be run exactly as Anthropic's Verification Portal shows it, because verification checks for exactly that setup. On AWS, that means a role named `AnthropicVerification`, whose only permission is to read its own definition. The same rule holds for the Google Cloud and Microsoft Azure setups. Location matters too: your admin should run it in the account whose ID you entered in the portal, so confirm which account they're signed in to before they begin.